# Tutorial: build a refusal retry in four stages with the Anthropic Python SDK

You will retry a refusal from `claude-opus-5-5` on `claude-opus-4-8` using fallback credit, a beta feature that bills the retry at cache read prices (set per model) when it carries the refusal's token.

**Stage 1: a request function.** The beta header and `cache_control` go on the original request and on every retry. `token or anthropic.omit` leaves the parameter out when there is no token, so one function covers both cases.

```python
def send(model, messages, token=None):
    return client.beta.messages.create(
        model=model,
        max_tokens=1024,
        cache_control={"type": "ephemeral"},
        messages=messages,
        fallback_credit_token=token or anthropic.omit,
        betas=["fallback-credit-2026-07-01"],
    )
```

**Stage 2: detect the refusal.** A response that fails this test is kept unchanged.

```python
response = send("claude-opus-5-5", messages)
details = response.stop_details
if details and details.type == "refusal":
    token = details.fallback_credit_token
```

**Stage 3: continue the partial answer.** Turn the refused content into a final assistant message. Drop `tool_use` blocks, and trim trailing whitespace if the last remaining block is text.

```python
def continuation(content):
    blocks = [block for block in content if block.type != "tool_use"]
    if blocks and blocks[-1].type == "text":
        blocks[-1] = blocks[-1].model_copy(update={"text": blocks[-1].text.rstrip()})
    return {"role": "assistant", "content": blocks}
```

When a token is present and `details.fallback_has_prefill_claim` is not `False`, send `[*messages, continuation(response.content)]` with the token to `claude-opus-4-8`.

**Stage 4: handle a rejected continuation.** If that call raises `anthropic.BadRequestError` (a 400), call `send("claude-opus-4-8", messages, token)`. The messages are the originals, untouched, and the token is the same one. The credit can still be redeemed this way, just without the partial assistant turn.

A last retry with no token may follow at the normal price, unless server tools have run. Print `response.model` at the end to see which model produced the final response.